# Security brief: what App Attest guarantees for an app that calls Claude

**Scope.** This brief covers `.appAttest` authentication in Claude for Foundation Models, a beta Swift package for iOS 27, macOS 27, visionOS 27 and watchOS 27.

**How trust is established.** Each installation uses Apple's App Attest service to show that it is an authentic, unmodified build of the app you registered. On first use of Claude, the app obtains a challenge from Anthropic, attests the device through `DCAppAttestService`, and exchanges the verified result for an access token billed to your workspace. The package runs this sequence and requests fresh tokens on expiry, which leaves no attestation code of yours to audit.

**What a token can do.**

| Property | Value |
|---|---|
| Lifetime | 1 hour |
| Reach | The workspace of the app integration (the app's registration in the Claude Console) |
| Allowed operations | Send messages, count tokens |
| End-user identity | None |

**What it does not establish.** The last row matters for design. App Attest identifies the app, never the person holding the device, so anything that varies per user has to be handled in your app.

**Response to compromise.** Revoke the integration. The App integrations page in the Claude Console (`platform.claude.com/keys/app-integrations`) lists integrations for all of the organization's workspaces, with a **Workspace** column and a **Workspace** filter to locate the right one. Choose **Revoke** from the row's three-dot **More actions** menu and confirm.

**Cost of that response.** Revocation is permanent and hits every bundle ID in the integration. Issued tokens are revoked and new ones are refused. Service returns only through a new integration and an app update carrying its client ID.